Figures from an earlier run, fund health among them, were computed against a particular saved portfolio, and that portfolio is the record of their basis. For this reason Claude is told to leave it untouched: no overwriting, no updating and no writing today's holdings into it. Claude should save a new portfolio instead. Anthropic's Claude for Financial Advisors plugin states this among its rules on fund health, meaning a connected platform's finding about the holdings, in `partials/rules/fund-health.md`.